The `/legal-clinic:build-guide` skill, part of Anthropic's legal-clinic plugin for law school clinics, interviews the supervising attorney on six topics in a fixed order. It begins with the practice area, moves to intake questions, and then covers pedagogy posture, the setting (assist, guide or teach) for how much the skills do versus the student. Review gates come fourth, cross-plugin checks fifth, and local rules last.